**I figured the API's overhead on a late result was a flat few tokens. True for long outputs too?**

No. Part of it scales with line count. In Claude API async tools, a late result is the `tool_result` block you send for a call after its first `status: "running"` answer. The API adds one or two tokens for each line of your output in that result, and the added text counts toward input tokens.

A 50-line lint report therefore gains 50 to 100 tokens from the per-line addition, and a 1,000-line test log gains 1,000 to 2,000. You don't write or parse this text. When estimating input tokens for late results, count lines as well as the length of the output.